A *directory resource*, as SEP-2640 (the Model Context Protocol Skills Extension, Final, created 2026-04-23) defines the term, is an MCP resource whose `mimeType` is `inode/directory`. When a server exposes an Agent Skill's namespace as individual files, each level of the directory tree counts as one. That covers the skill root, such as `skill://pdf-processing`, and every subdirectory below it, such as `skill://pdf-processing/templates`.